`<use_parallel_tool_calls>` tags wrap the stronger system prompt for Claude 4 and later models, recommended if the default isn't sufficient. It pushes Claude toward parallel tool calls (several tool calls in one response) through a general rule, a priority, and two concrete examples about reading files and running read-only commands:

```text
<use_parallel_tool_calls>
For maximum efficiency, whenever you perform multiple independent operations, invoke all relevant tools simultaneously rather than sequentially. Prioritize calling tools in parallel whenever possible. For example, when reading 3 files, run 3 tool calls in parallel to read all 3 files into context at the same time. When running multiple read-only commands like `ls` or `list_dir`, always run all of the commands in parallel. Err on the side of maximizing parallel tool calls rather than running too many tools sequentially.
</use_parallel_tool_calls>
```